**Fenced-in shell commands and a move from browser to terminal**

Tomasz builds data pipelines on a Mac. He has two wishes. He would like the shell commands that Claude runs to happen in a confined environment, and he would like to pick up in his terminal a job he started in the browser, without retyping the context.

Claude Code 2.0.24 (October 20, 2025) addressed both. It released a sandbox mode for the BashTool, the tool through which Claude Code runs bash commands. That release covered Linux and Mac, so Tomasz's laptop qualified, as did his colleague's Linux workstation.

The same version added Web to CLI teleport, which takes work from Claude Code on the web to the command-line interface. Tomasz can run `claude --version` to confirm that his installation is 2.0.24 or newer.